**Q: My Jupyter kernel got interrupted halfway through the knowledge-wiki build. I assume everything written to the wiki so far is gone?**

It isn't. The wiki in Anthropic's knowledge-wiki quickstart (anthropics/claude-quickstarts, `managed-agents/knowledge-wiki`) lives in a Claude Managed Agents memory store, and that store keeps whatever was already written. When the kernel is interrupted during the "Run the build" cell, the cell's `finally` block cleans up in order. It asks the agent to stop the run and waits for the run to end. Then it saves the records and archives the session. Read the output afterward, because if it says a session was not archived, you need to archive that session yourself.